**Postmortem: the grading method nobody had approved**

*Summary.* A team built an eval for its Claude-powered meeting-notes feature, meaning a set of inputs, a way to run the app on each, and a way to grade each output. When the grades arrived, the product owner didn't recognize what they measured.

*What happened.* The grading method went through five revisions in chat. The owner asked for action items to weigh more, then asked for length to be ignored, then partly reversed the second request. She stopped replying after the fifth revision, and the person building the eval took the quiet as consent.

*How `/claude-api build-eval` handles the same situation.* This command from the `claude-api` skill always stops at two sign-offs, one for the inputs and one for the grading method. At each, the assistant states its proposal, asks for approval, and builds nothing on it until the user gives a clear yes. Three rules of that workflow would have applied:

1. Silence is not approval, and neither is the assistant's own opinion that the proposal is fine.
2. The two sign-offs are the only places where the workflow waits for a prose reply instead of a click.
3. When agreement takes several rounds, the final version is restated in a single message and confirmed once more, since both sides easily lose track of what was agreed.

The rest of the workflow is guidance that adapts freely to the user's situation.

*Why it mattered.* An eval's exact shape counts for far less than whether its owner sees the inputs and says "yes, those are the cases I care about," then sees the grades and says "yes, that's measuring the right thing." This eval failed the second test.